Is the warm-up call doing anything? A developer of a bread-baking coach can't tell from a stopwatch. The coach uses a Claude 4.6 model with extended thinking (`thinking.type: "enabled"`), and its startup call omits that setting.

The startup call is a Claude API cache pre-warm, a `max_tokens: 0` request that writes the prompt cache ahead of traffic. It has to omit extended thinking, because the combination is rejected with an `invalid_request_error`. The pre-warm and the real requests therefore differ. Whether real requests can still read the entry depends on where the model renders the thinking configuration in the prompt, and that is not stated per model.

Measure it instead: pre-warm, then read `cache_read_input_tokens` on the first real request to see whether the cache was hit. The same check applies on earlier models and Claude Mythos Preview, which also accept extended thinking.